An online furniture shop written in PHP wants Claude to draft product descriptions through Amazon Bedrock. The web team does not want to manage an access key ID, secret key and session token, and the company's platform group offers one token instead. That is bearer token authentication, which replaces AWS credentials. In the Anthropic PHP SDK, the factory method is `Bedrock\Client::withApiKey`, which takes the token first and the region second. The request below goes to Claude Opus 4.6 on the `bedrock-runtime` endpoint:

```php
<?php

use Anthropic\Bedrock;

$client = Bedrock\Client::withApiKey('your-bearer-token', 'us-west-2');

$message = $client->messages->create(
    maxTokens: 1024,
    messages: [
        ['role' => 'user', 'content' => 'Describe an oak side table.']
    ],
    model: 'us.anthropic.claude-opus-4-6-v1',
);
echo $message->content[0]->text;
```

The counterpart for ordinary AWS keys is `Bedrock\Client::withCredentials`.